**Our dependency list has Anthropic's C# SDK marked as MIT. Is that still accurate?**

Only for part of it. The Anthropic SDK for C#, the library that gives C# applications access to the Claude API, is licensed under the Apache License, Version 2.0. The project changed to that license from the MIT License, and two things remain under MIT: versions of the SDK released before the change, and third-party contributions that were merged before the change. An MIT entry is therefore correct for a version that predates the switch. For a version released after it, record Apache License 2.0 and note that the earlier third-party contributions keep their MIT terms.